Jonas wrote a small Python agent that grabs the first item of Claude's reply and treats it as the function call. It fails now and then on Claude Haiku 5.5 because the first item is sometimes something else.

A Claude response holds a list of content blocks, each with a `type`. Claude Haiku 5.5 (`claude-haiku-5-5`) may return thinking blocks before the `tool_use` block, which is the block carrying the tool call. The position of that block therefore varies, and code should read blocks by type rather than by position. With the Anthropic Python SDK:

```python
for block in response.content:
    if block.type == "tool_use":
        print(block.name, block.input)
    elif block.type == "text":
        print(block.text)
```

This loop handles the tool call wherever it appears in `response.content` and passes over any thinking blocks that come ahead of it.